**No more logging in to look up a label**

Each time the team behind a quiz generator for teachers provisions an environment, someone signs in to the Claude Console just to see what state the connected bucket is in. Their provisioning tool is written in Python and could ask directly.

The Admin API covers customer-owned storage for Enterprise Frontier Safeguards (EFS, in beta) on Claude Platform. It represents a bucket as an External Storage, which is Anthropic's record of the bucket and not the bucket itself. Retrieve the record by its ID with the Python SDK and read `storage.status.type`:

```python
client = anthropic.Anthropic()

storage = client.beta.organization.external_storage.retrieve(
    "estrg_01SDCCSbTxrXDpWc1phhtcfK"
)

print(f"status: {storage.status.type}")
```

The value is `pending_configuration`, `available`, `active`, or `draining`. Since `active` can show before objects arrive, the tool shouldn't treat it as confirmation that data is stored.